Grace runs sales enablement and asked her administrator to wipe Claude's record of a Slack thread about last quarter's retired pricing deck. A week later, the summary page Claude published is still on claude.ai, and Claude's saved notes still mention the deck.

That is the expected result of deleting a Claude Tag session, the stored record of Claude's Slack work, through the Compliance API. After the deletion, the API stops returning the session and its transcript, but some data about the session stays. Memory, meaning the notes Claude saved, stays too, and so do artifacts, the pages that the session published to claude.ai. To clear an outdated note, Grace can tell Claude in the channel to forget the entry, or an Owner can delete the memory file. Session deletion applies to the Enterprise plan with the Compliance API enabled, and its endpoint is in beta.